Anyone using a Claude Buddy Cardputer away from the event it was set up for has two ways to change its WiFi behavior: edit the credentials in `buddy/device/wifi_event.py`, or delete the `_connect_wifi_with_splash()` call from `main.py`. Left unchanged, the device tries the hard-coded network `cardputer` each time it boots and reports the outcome on its LCD. A failed attempt does not block anything, because the launcher menu still comes up. This event WiFi auto-connect is part of the buddy bundle installed by the m5-onboard skill in Anthropic's cwc-makers plugin.